**Checklist: before you take an interleaved-thinking agent off the Claude API**

Your agent reasons between tool calls on the Claude API, and you plan to run it on Claude Models on Google Cloud (Google managed) or Microsoft Foundry. Work through these checks first.

1. **Which API does the agent use?** On the Claude API, interleaved thinking is offered through both the Messages API and Managed Agents. On the Google-managed platform, on Foundry hosted on Anthropic and on Foundry hosted on Azure, only the Messages API is listed for it. Managed Agents has no entry on any of the three.

2. **Is the model Claude Mythos Preview?** That model supports interleaved thinking on the Claude API, yet none of these three platforms includes it among the models for the feature. Choose another model before moving.

3. **Is the model on the target's list?** The Google-managed platform and Microsoft Foundry (hosted on Anthropic) have an identical list for the Messages API. It holds 17 models at Available status and two in beta, Claude Opus 4.5 and Claude Haiku 4.5, which interleave only with the deprecated extended thinking and the beta. Microsoft Foundry (hosted on Azure) has its own, shorter list, so check it separately.

4. **What is the data handling status?** Interleaved thinking is eligible for zero data retention, with restrictions that apply to Covered Models, and it is eligible for HIPAA. The applicable endpoint is `/v1/messages`.